With no research budget, a solo founder planning software for property managers wants to learn what people dislike about the products they already use.

Anthropic's Founder's Playbook points to public reviews. It says Claude Code can synthesize customer reviews across G2, Capterra, Reddit, and the App Store to surface recurring complaints and unmet needs, and it describes this as essentially free qualitative research on competitors' customers.

The accompanying exercise uses Claude Cowork: direct it to synthesize competitor reviews across key sources and identify the top complaints that existing solutions haven't resolved. She then compares that list with her hypothesis. If the hypothesis addresses one or more complaints, the guide counts that as strong evidence of problem-solution fit, meaning evidence that she is solving a real problem for real people. If it addresses none, the guide says that is worth knowing too.